**Workspace scope of a federation rule's token**

A federation rule in the Claude API (the `FederationRule` object, which binds an external OIDC identity to Anthropic) mints OAuth access tokens that are each scoped to a single workspace. That workspace is one where the rule is enabled. When the rule is enabled for more than one workspace, the caller chooses which one at exchange time, and the resulting token covers only that choice.